**Finding out where a member's cap comes from**

A Claude Enterprise member's usage credit cap need not be written for that person. Without a per-user override, it is inherited from the seat tier, from the group when limits are group-based, or from the default for the whole organization. The value that results is called the effective spend limit. To see it for all current members, together with spend so far this period and a `source` field naming its origin, call `GET /v1/organizations/spend_limits/effective` in the Claude Enterprise Admin API (public beta; Enterprise plan and usage credits required).